**Q: If a lab adopts Bluenote, does it have to give up its current systems and change how its scientists work?**

That is not how Bluenote describes its approach. The company, which builds Claude-powered agents for life sciences organizations, integrates with clients' existing systems and data warehouses. Anthropic's case study says this lets Bluenote meet subject matter experts where and how they work, without disrupting established practices or compromising regulatory standards. The burden it aims to lift is paperwork. Fatima Sabar, Bluenote's CEO and Founder, put it this way: "No PhD scientist with 20 years of experience wants to spend half their time on FDA paperwork."